**Admin here. Can I keep Claude Code from using the 1M context window? I figure hiding the `[1m]` entries isn't enough if some models use it by default.**

One variable covers both cases. Setting `CLAUDE_CODE_DISABLE_1M_CONTEXT` to `1` turns off 1M context window support in Claude Code. The `[1m]` model variants are removed from the model picker, and models that run with the 1M window by default are held to a 200K window. It is useful for enterprise environments with compliance requirements.

```json
{
  "env": {
    "CLAUDE_CODE_DISABLE_1M_CONTEXT": "1"
  }
}
```

Placed under the `env` key of a `settings.json` file, it applies however `claude` is launched.